A finance lead at a larger logistics company must hire an experienced analyst who will manage no one, and he has not designed the interviews yet.

The job-post-builder skill in Anthropic's Small Business plugin has a five-stage default for a mid-senior individual-contributor (IC) role at a larger company:

| Stage | Interviewer | Focus |
|---|---|---|
| Phone screen | Recruiter | Communication, baseline fit, logistics |
| Hiring manager interview | Hiring manager | Scope, ownership, role-specific depth |
| Peer interview | Team member | Collaboration, working style |
| Skills or case exercise | Senior IC | Relevant technical or domain depth |
| Final or culture interview | Skip-level or exec | Values, long-term trajectory |

The default applies when the user does not yet know their process. The skill tells Claude to suggest it and confirm before proceeding, since each stage gets its own question set in the interview guide.